A developer contributing a stream adapter to the Anthropic C# SDK assumes that each piece of a reply opens empty and then fills in through small updates. His adapter loses some pieces entirely and leaves others incomplete.

The contributor guide, CLAUDE.md in anthropics/anthropic-sdk-csharp, explains both failures. Not every content block has deltas, the incremental update events. Some blocks arrive complete in `content_block_start`: `redacted_thinking`, server-tool results and MCP tool results, with new block types continuing to appear. For that reason the code should default to passing whole blocks through.

The opposite case also exists. Some fields arrive only as deltas and are absent from the start block, a thinking block's `signature` being the guide's example. His adapter therefore has to keep the start block's content and apply the later deltas too.